**Q: If Claude Code can't fetch my company's managed settings, am I running with no policy at all? My warning says `using cached policy`.**

No, not in your case. When the "Remote managed settings failed to load" warning reads `using cached policy`, Claude Code has your organization's server-managed settings saved from an earlier successful fetch, and it runs the session on that saved copy. One exception applies: the withheld environment variables aren't applied from the cache, so the session follows the cached policy minus those variables.

A session runs without server-managed settings in the other case, when there are no cached settings to apply. The warning line then reads `no remote policy applied` instead.